**`apiUsage` in `ContextUsageResponse`**

`apiUsage` is an optional key of `ContextUsageResponse`, the result of `ClaudeSDKClient.get_context_usage()` in the Python Agent SDK. It holds the usage from the latest API response only. It is not a running total for the session. According to its type, the key can be missing, and when present its value is either a dict or `None`.

```python
apiUsage: NotRequired[dict[str, Any] | None]
```